By default, Claude Desktop on 3P requests whichever OAuth scopes a managed MCP server advertises. An administrator who wants specific scopes writes them as one string, separated by spaces, in the `oauth.scope` key of the `managedMcpServers` entry. In three cases the key can't be skipped: when a tenant ID is given (`tenantId`), when people are signed in automatically (`autoConnect`), and when the resource parameter is dropped (`omitResource`).